**Troubleshooting Claude Code auto mode: blocks and missing verdicts**

In auto mode, a classifier model reviews Claude's actions and returns a verdict. These entries cover cases where the verdict is missing or keeps going against routine work.

*Symptom: an action was blocked, but it isn't on the **Recently blocked** tab in `/permissions`.*

The classifier may have given no verdict. There are two causes: a safety check separate from auto mode refused the request that the classifier itself made, or the classifier's response couldn't be parsed. In both cases Claude Code blocks the action and leaves it off that tab.

*Symptom: several actions were denied, yet auto mode never paused.*

Auto mode pauses at 3 blocks in a row or 20 blocks total, but some denials are excluded. When the separate safety check refuses the classifier's own request, the resulting denial counts toward neither number.

*Symptom: the turn stopped after responses that had no verdict.*

If the session is under server-side classifier review, Claude Code can end the turn once the server has repeatedly answered without a safety verdict.

*Symptom: ordinary actions keep getting blocked.*

The usual reason for repeated blocks is that the classifier lacks context about your infrastructure. Two remedies exist. Report false positives with `/feedback`, or ask an administrator to configure trusted infrastructure. An administrator can add trusted repos, buckets, and services through the `autoMode.environment` setting.